Schema validation for structured outputs in the Claude Java SDK rejects a class when none of its fields or getter methods can produce a schema property. Cases that trigger the error include these:

* The class has no fields or getter methods.
* All `public` members carry `@JsonIgnore`, the Jackson annotation that excludes a member.
* All non-`public` members lack `@JsonProperty`, the Jackson annotation that includes one.
* A field has a `Map` type, which produces an empty `"properties"` field.